Bypass permissions mode could be kept out of the VS Code permission mode picker starting with Claude Code 2.1.69, released March 5, 2026. The picker read the user's effective settings, managed and policy settings among them, and dropped that mode when it found `disable` as the value of `permissions.disableBypassPermissionsMode`. In the same release, limits such as remote control restrictions began to be retrieved for OAuth users on the Team plan as well as Enterprise, through an extension of policy limit fetching.